Plenty of unused tokens in a 1M-token context window is no guarantee that a media-heavy Claude API request is small enough to send. A large number of images, or a few very large documents, may run into a different ceiling while the token count is still under the limit. That ceiling is the set of request size limits.